The Quick Diagnostic Checklist in the Zoom plugin's troubleshooting guide gives items to confirm for a Zoom Video SDK app on Linux:

- PulseAudio is installed and configured, and `~/.config/zoomus.conf` exists.
- Qt5 libraries are copied from the SDK, Qt5 symlinks are created, and LD_LIBRARY_PATH is set correctly.
- The JWT is valid and unexpired, and the session name matches its `tpc` claim.
- All delegate methods are implemented, and subscriptions happen in the correct callbacks.
- Heap memory mode is in use, and the domain is `https://zoom.us`.
- A GLib main loop runs, and SDK calls come only from the main thread.